**Q: Do adaptive thinking and effort conflict? I figured I had to pick one or the other in a Java request to Claude.**

They are meant to be used together: combining them on one builder is how a Claude API call gets cost-quality control. Adaptive thinking, the recommended mode for Claude 4.6+ models, lets Claude decide when and how much to think. Effort is a level you choose from `LOW`, `MEDIUM`, `HIGH`, `XHIGH` and `MAX`, nested in `OutputConfig`.

```java
MessageCreateParams params = MessageCreateParams.builder()
    .model("claude-opus-5-6")
    .maxTokens(16000L)
    .thinking(ThinkingConfigAdaptive.builder().build())
    .outputConfig(OutputConfig.builder().effort(OutputConfig.Effort.HIGH).build())
    .addUserMessage("Compare these two caching strategies for a product catalog.")
    .build();
```

Change the effort constant to shift the balance between cost and quality. On Claude Opus 5.6, Claude Sonnet 5.6 and Claude Opus 5.5 thinking is always on, so the `.thinking(...)` line is optional there.